**Building the `INVALID_JSON` wrapper**

The `INVALID_JSON` wrapper is the single-key object that carries unparseable tool input back to Claude when fine-grained tool streaming in the Messages API delivers invalid JSON. Build it with a JSON library and avoid concatenating strings. The library correctly escapes quotes and other special characters in the invalid input. In Python, with `raw_input` holding the accumulated fragments, the standard `json` module produces the string for the tool result's `content`:

```python
import json

content = json.dumps({"INVALID_JSON": raw_input})
```